**Claude Slides: sharing a deck**

Claude Slides lets you share and edit a deck with your team directly in Claude. A new deck is not open to other people until you share it. To give teammates access, click Share, add the people you want, such as your manager and your sales engineer, and grant them edit access. From that point they can work on the deck with you, for example on a territory review ahead of a leadership meeting.